A security engineer at a logistics company keeps one dashboard for firewall, identity and endpoint alerts. She wants it to also show when a colleague records a statement about one of the organization's recommended security settings on Claude.

Those records exist as Security posture activities in the Compliance API Activity Feed. A job that reads the feed on a schedule can forward each one as an event to a security information and event management (SIEM) system.

The job needs a Compliance Access Key, and two conditions apply to it. The key must cover the organization in question, and it must carry one of two scopes: `read:compliance_activities` or `read:org_audit`. Either scope is enough. The Compliance API has to be enabled first, and she should also confirm that her organization is among those that have Security posture activities.